**Q: Does the advisor in Claude Managed Agents take over part of the task, like a subagent would? And whose pricing applies?**

It takes over nothing. An advisor is a model that the session's primary thread consults mid-turn for guidance, such as planning an approach or reviewing work. The primary thread keeps doing the work itself. Choose an advisor when one agent should carry out the task and an advisor model's judgment is wanted at key moments, for example at the planning stage or for a final review.

Consultations are billed at the advisor model's rates. Only the primary thread can consult the advisor; no other thread in the session can. Advisors are part of the beta multiagent orchestration feature, and advisor models are not available on Amazon Bedrock.